The Zoom MCP server's current live schema, according to the Zoom plugin's tool reference, uses these parameter names:

```
q
from
to
page_size
```

The reference warns against relying on older examples written with a different set:

```
query
startDate
endDate
pageSize
```

The current names appear on tools such as `search_meetings`, where `q` is the search keyword, `from` and `to` are UTC datetimes and `page_size` sets results per page.